Hand-written HTTP wrappers have piled up in a Go service at a meal-kit company. The service lists the organization's members, checks rate limits, and audits keys, and every new call means another struct and more request code.

Most of those wrappers can go. On August 26, 2026, the Admin API became available in the `ant` CLI and in the Python, TypeScript, C#, Go, Java, PHP, and Ruby SDKs under `client.beta.organization`. Coverage included organization info, members, invites, workspaces and workspace members, API keys, rate limits, service accounts, workload identity federation issuers and rules, and customer-managed encryption keys.

Some calls were left out. Usage and cost reports remained curl-only, as did the Claude Enterprise user-management and analytics endpoints. The service's monthly spending summary therefore keeps its direct HTTP request, while the member, key, and rate-limit code moves to the Go SDK.